# How to Review `k12-lesson-differentiation` Pages for Accessibility

Anthropic's `anthropics/k12-teacher-skills` repository includes `k12-lesson-differentiation`, a skill that adapts an existing lesson into below-, at- and above-level tiers. The accessibility rule in the skill's output contract starts from the assumption that the pages get photocopied. The questions below test a page against that rule and against one related rule for the below tier.

1. **Does any meaning depend only on color, position or decoration?** The contract requires meaning to live in the words. Color is allowed and welcome, provided that it is never the sole carrier of meaning.

2. **Do directions name the thing that they point to?** Claude is told to send students to a named element such as "the Evidence column" and never to "the box on the right," which depends on position.

3. **Is every write-in space labeled?** Each space where a student writes needs a label stating what belongs in it.

4. **Do drawn responses have written instructions?** Where the student draws rather than writes, as on a number line, the task has to be stated in words.

5. **On a below-tier page, does the wording respect asset framing?** Asset framing is the contract's rule that student-facing language on below-tier documents must not signal reduced expectations, and that scaffolds appear as natural task design rather than as announced supports. A label added to satisfy question 3 on such a page therefore says what goes in the space and does not mark the task as a supported one.